**How an MCP client asks for a resource's data**

To get data from a Model Context Protocol (MCP) server, a client has to say which resource (a piece of data the server exposes) it wants. It does so with a URI such as `docs://documents`, which works as the resource's address. The interaction is one request followed by one response: the client sends the URI, and the data comes back from the server. The message that carries the URI is named `ReadResourceRequest`.